The `traceparent` header on Anthropic SDK requests is written with your application's OpenTelemetry propagator. The Claude API reads trace context from this W3C header to nest its spans under yours. The sampled flag inside it follows your application's sampler. If the application uses a propagator other than W3C trace context, B3 for example, add the W3C trace context propagator as well.